`date` is an optional query parameter of the Claude API's beta Get Skill Usage endpoint, `GET /v1/organizations/analytics/skills` (Claude Enterprise plan, API key with the `read:analytics` scope). It takes a UTC date in YYYY-MM-DD format and selects the single day to report skill usage for. The value can be no earlier than 2026-01-01. A request sends either `date` or `starting_date`, the parameter that begins a date range, but not both.

```http
GET /v1/organizations/analytics/skills?date=2026-02-10
```